Attestations are part of the Claude Enterprise security center, the Organization settings page that Anthropic announced in beta on November 5, 2026. They give admins a shared workspace for security reviews. In that workspace, admins can work through the review process together once: they record the current state of each control, accept risks, and flag issues, all in one place.